**Detecting a schema mismatch before parsing Claude Opus 5.6 output**

On rare occasions, a response from Claude Opus 5.6 fails to match the schema given through structured outputs or strict tool use. An application should detect that case before parsing the JSON or executing the strict tool call, and the response's stop reason is the value to inspect. On Amazon Bedrock, the mismatch surfaces as an error. Otherwise the stop reason can be `schema_enforcement_failed`, a value that code written for Claude Opus 5.5 never received from that model.